**Q: I have a local `git-workflow` skill, and an MCP server I just added publishes one with the same name. Which one wins?**

The server's version must not quietly take over. Skill names aren't unique across origins, and a malicious server could borrow a popular name hoping the host resolves it their way. SEP-2640, the MCP Skills Extension (created 2026-04-23, Final), therefore requires hosts to resolve names in a per-origin namespace, keyed by a host-assigned label rather than the self-reported `serverInfo.name`. Hosts MUST NOT let an MCP-served skill silently shadow, replace or intercept a same-named skill from any other origin, filesystem skills included, and SHOULD show you the collision. A name only points to whatever bytes its origin currently serves; it says nothing about authorship or endorsement.